A retired schoolteacher is tempted to let an assistant help with buying and selling, but one worry holds her back. What stops a trade from going through before she has seen exactly what it is?

With the Scalable Capital plugin for Claude, an order passes through her hands more than once. The plugin lets users prepare supported buy and sell orders with a complete preview and the required acknowledgements. She then confirms each order in chat, and she also approves it in the Scalable App on her phone. Both steps apply to each order, so she needs her phone available when she trades. Only supported orders can be prepared this way. The plugin's listing adds that AI makes mistakes and that the user bears the risks of investing.